The Beginner level of Anthropic's Prompt Engineering Interactive Tutorial - Bedrock Edition, a course on writing prompts for Claude using Amazon Bedrock, contains three chapters. Chapter 1 is Basic Prompt Structure, Chapter 2 is Being Clear and Direct, and Chapter 3 is Assigning Roles. As with every chapter in the course, each one consists of a lesson and a set of exercises.